Assets, maintenance work orders, maintenance history and PM schedules become available, with nothing built, by connecting to the hosted MCP server at `mcp.limblecmms.com`. Authentication uses an API client ID and secret, which an admin creates in the vendor's admin settings and which belong in connector settings rather than in the conversation. The vendor is Limble, and its Limble CMMS falls outside the four supported connectors of the Claude for Manufacturing plugin. The plugin's access ladder uses it to illustrate Tier 1, the case of a vendor-published MCP.